After each build, a web agency's test runner captures a screenshot to disk, while the approved design sits at a web address. Someone compares the two by eye every morning, and the team wants Claude to do a first pass.

One vision request in the Claude API C# SDK can hold both pictures. The content list takes several `ImageBlockParam` entries, mixing base64 and URL sources, plus a `TextBlockParam` with the question:

```csharp
using System;
using System.Collections.Generic;
using System.IO;
using Anthropic;
using Anthropic.Models.Messages;

AnthropicClient client = new();

string imageData = Convert.ToBase64String(File.ReadAllBytes("screenshot.png"));

var response = await client.Messages.Create(new MessageCreateParams
{
    Model = "claude-opus-5-6",
    MaxTokens = 1024,
    Messages =
    [
        new UserMessageParam
        {
            Content = new List<ContentBlockParam>
            {
                new ImageBlockParam { Source = new Base64ImageSource { Data = imageData, MediaType = MediaType.ImagePng } },
                new ImageBlockParam { Source = new UrlImageSource { Url = "https://example.com/design.jpg" } },
                new TextBlockParam { Text = "How does the screenshot differ from the design?" },
            },
        },
    ],
});
```

Replacing `new List<ContentBlockParam>` with a bare `[...]` causes error CS9174.